The computed-figures rule in Anthropic's Claude for Manufacturing plugin, written in `computed-figures.md`, leaves certain other plugin rules as they were. A figure that cannot be read is still reported as unreadable, and the figures block, the table of reported numbers, carries a row for it with the reason and never a guess. The file also states that "Computing a figure is not applying a fix." Anything that changes data still needs the user's yes.